**Q: I set everything to "Always allow," both the org tool policy and every custom role, yet people in Cowork still have to approve write actions on each task. Is it broken?**

It's working as designed. Claude Cowork has its own organization setting, named Allow "Always allow" for connector tools, that gates write-capable connector tools. It is off by default, and custom role grants on Enterprise plans can't override it. While it stays off, the write tools still work in Cowork, but "Allow for all tasks" is grayed out and members approve them per task, even when the organization-wide tool policy and every role grant say "Always allow." Turn that Cowork setting on if you want members to stop approving these tools task by task.